**Q: I'm building my own meeting window with Custom UI mode in the Zoom Meeting SDK for Windows. What do I create first, and in what order does the rest follow?**

The partner-built Zoom plugin in the anthropics/knowledge-work-plugins repository gives six steps, performed during meeting connect:

1. `CreateCustomizedUIMgr(&pMgr)` is a global function that creates the manager.
2. `pMgr->SetEvent(&listener)` registers for destroy notifications.
3. `pMgr->CreateVideoContainer(&pContainer, hParentWnd, rc)` creates the rendering surface inside your parent window.
4. `pContainer->SetEvent(&containerListener)` registers for layout and render events.
5. `pContainer->Show()` and `SetBkColor()` configure its appearance.
6. `pContainer->CreateVideoElement(&pElement, type)` creates the render slots where video appears.

The manager comes first, the container is made from the manager, and the elements are made from the container. There are two `SetEvent` calls, one on the manager and one on the container, each with its own listener.